**Q: Once I've found some interesting startups and founders with Harmonic in Claude, can I keep them organized somewhere?**

Yes, in lists. The Harmonic listing in the Claude marketplace lets users create and manage lists of companies and lists of people, with three tools for each kind.

For companies:

- `create_company_list`
- `add_companies_to_list`
- `get_company_list_entries`

For people:

- `create_people_list`
- `add_people_to_list`
- `get_people_list_entries`

The two sets mirror each other. Each has one tool named for creating a list, one for adding to a list and one for getting a list's entries. Startups would go through the company tools and founders through the people tools.